**My Claude agent says nothing between tool calls**

*Users watch my agent run one tool after another with zero commentary, and they think it has frozen. Has Claude stopped writing notes about what it's doing?*

It may be writing them in a place you aren't displaying. Some Claude models write progress updates, which are notes between tool calls. On those models, the notes come back as thinking blocks, and those blocks are empty by default. Your interface therefore has nothing to show, and the agent looks silent.

The fix is to show progress updates. This applies only to the models that write them, so confirm that the model your agent uses is one of those.